A café owner whose accounts are in MYOB types "show me last quarter and FYTD" and then wonders which months he will get, since his business year does not start in January.

The report-builder skill in Anthropic's Small Business plugin settles this with a default. For MYOB reports, any period reference, such as "last quarter" or "FYTD" (financial year to date), means the business financial year unless the owner says calendar. If the café owner wants calendar quarters, he has to say so. The skill also tells Claude to resolve the financial-year dates once and reuse them across the whole run, so the sales, profit and other figures in his report share the same period boundaries.